An application built on Claude Managed Agents (beta) might offer two buttons while the agent is consulting its advisor model: skip the advice, or stop the session. Skipping leaves the agent's turn intact; the agent sees a generic notice and continues. Stopping halts every thread, the primary included, and ends the advisor thread with no advice delivered. Both buttons send a `user.interrupt` event. The skip button includes the advisor thread's `session_thread_id`, and the stop button sends a session-level interrupt.